Monday's test report for a grocery delivery app's shopping agent shows nine failures, and the product manager cannot tell which deserve attention first. Meanwhile an engineer proposes deleting two tests that depend on an unfinished feature.

The case shape in the `commerce-evals` skill, from the commerce-builder Claude Code plugin in anthropics/commerce-agents, handles both issues. Each eval case has a `priority` (critical, high, medium, or low) and a `difficulty` (easy, medium, or hard). These two fields let a report say which failures matter. A case that cannot run yet is kept: it carries `skip` with its reason rather than being deleted.

```json
"priority": "critical",
"difficulty": "hard",
"skip": "<reason, when a case cannot run yet>"
```

The engineer's two tests stay in the suite, each stating why it is not running.